**Q: What dollar cutoffs does tax-season-organizer use when it flags people for 1099s?**

The skill, from Anthropic's small-business plugin, applies a USD 600 threshold and sorts payees into three groups. A payee paid at least USD 600 for services, such as a contractor, freelancer or consultant, is flagged for a 1099-NEC. A payee paid at least USD 600 for rent, attorney fees, or prizes and awards is flagged for a 1099-MISC. Payees paid between USD 400 and USD 599 get a near-threshold alert: they are close to the line, and the accountant may want to verify them.